**`/loop 5m` timing in Claude Code**

`/loop 5m` creates a session-scoped scheduled task with the cron expression `*/5 * * * *`.

```text
/loop 5m check the deploy
```

Unlike other recurring tasks in a Claude Code session, this one isn't delayed by jitter, the offset that normally starts recurring runs late. Each run instead begins 4 minutes 45 seconds after the previous one. The 15-second head start exists because a run exactly five minutes later would begin after a five-minute prompt cache had expired.